Answering product support questions in Slack, spotting keyword and content gaps in SEO data for marketing, and helping sales convert a narrative into a technical document or red-team an argument before a customer hears it are all non-engineering jobs Claude does at one security company. That company is Doppel, the social engineering defense platform. Anthropic's case study of Doppel says all staff there can access Claude and that each team puts it to use in some form.